**Searches running through Bash instead of `Glob` and `Grep`**

On a native macOS or Linux build of Claude Code, searches moved into the Bash tool as of version 2.1.117, released April 22, 2026. The gain was speed, since a search no longer took its own tool round-trip. That release left Windows and npm-installed builds as they were. On the affected builds, the `Glob` and `Grep` tools were replaced by two embedded programs, `bfs` and `ugrep`.